**Forty reported vulnerabilities and one afternoon**

Kofi, a junior engineer on an e-commerce team, has been assigned the results of the first security scan. The list is long, and he doesn't fully understand some of the entries.

In Claude Security, a beta feature of Claude.ai for Claude Enterprise accounts, a Project's Findings tab lists its open findings. Each one gives him:

- the vulnerability type and severity;
- the affected file and line;
- a description of the issue;
- the evidence and reasoning behind it;
- a suggested fix.

Findings are categorized by severity to help with prioritizing, and the recommended order is to begin with the highest-severity items and work through the list from there.

When an entry remains unclear after he has read the evidence, Kofi can ask Claude about that finding in the Project's chat.